An automation consultant, Leila, chains two steps in a script: ask Claude about a project, then condense the conversation. Whenever step one hits its turn limit, the script crashes and step two never starts.

In the Claude Agent SDK, a single-shot `query()` yields its error result and then throws in TypeScript or raises in Python. Reaching `maxTurns` / `max_turns` is one way to get such a result. Catching the exception lets the follow-up `/compact` command, which summarizes older messages, still run on the same conversation. Inside her Python `async` function:

```python
try:
    async for message in query(
        prompt="Explain what this project does",
        options=ClaudeAgentOptions(max_turns=2),
    ):
        print(message)
except Exception as error:
    print(f"Session ended with an error: {error}")

async for message in query(
    prompt="/compact",
    options=ClaudeAgentOptions(continue_conversation=True, max_turns=1),
):
    print(message)
```

TypeScript code uses `try`/`catch` around the `for await` loop in the same way.